Copying from an older internal service, a new hire building an invoice-matching tool finds the line `anthropic-beta: files-api-2025-04-14` on every file request. She needs to know whether her tool requires it and whether the older service is about to break.

Neither is the case. The Claude Files API, which stores uploads for reuse by `file_id`, is out of beta and needs no beta header, so her tool can leave the line out. Migrating off `files-api-2025-04-14` is optional. Requests that still send it keep working and keep returning the beta response shapes, so the older service runs until someone changes it.

The header does decide which shapes come back. Removing it switches requests to the current ones: a list response becomes `{ data, next_page }` in place of `{ data, has_more, first_id, last_id }`, and file objects gain `expires_at`. Parsing code borrowed from the older service needs updating to match.